**Q: I've got a `MessageBatchIndividualResponse` for a request that went fine. How do I dig down to the words Claude wrote?**

Go through three levels in the Java SDK. `response.result().succeeded()` holds the model's reply for a successful Message Batches API request. Within it, `ok.message().content()` lists the content blocks. On each block, `block.text()` is present for text blocks, and `text.text()` is the string itself.

```java
StringBuilder reply = new StringBuilder();
response.result().succeeded().ifPresent(ok ->
    ok.message().content().forEach(block ->
        block.text().ifPresent(text -> reply.append(text.text()))));
```

Both `ifPresent` calls act as filters: the first skips requests that did not succeed, and the second skips blocks that aren't text.